**Redeemed, sandboxed or malformed: errors that a tokenless retry resolves**

Three messages in the fallback credit beta on Claude Platform can each be handled by resending the request with no credit token:

```text
fallback_credit_token: has already been redeemed; retry without it
fallback_credit_token: cannot be redeemed from a sandbox with restricted network access; retry without it
fallback_credit_token: invalid or malformed
```

All three are 400 `invalid_request_error` responses to a retry of a refused request on another model. The last one has a second fix as well: because it means that the token was changed or cut off, sending the token exactly as received is the alternative.